**No phase is left open when a run ends**

By the time `workflow_run.status_ended` arrives, each phase that started in that workflow run has been closed. In the Claude Managed Agents beta, phases are the named stages of a run, the execution of an agent-written multi-agent program. A phase still in progress when the run ends is closed by that ending, using the same event as a phase the workflow simply left. So a closed phase is not proof of finished work: the closing event, `workflow_run.phase_ended`, is silent on completion.